**Q: I want my diagram to show how many customers take each onboarding route as well as the routes themselves. What should I ask Claude for?**

Ask for a Sankey flow diagram. Claude can transform your process documentation into an interactive one, where each path is a flowing band and the width of the band shows the volume on that path. That makes it a good fit for comparing primary, alternative and exit routes at a glance. In the Claude Academy onboarding example, the primary path carried 62% of customers and got the widest band, an alternative path for data prep carried 23%, an enhanced path for premium service carried 12%, and a thin exit band showed the 3% who dropped off.